`ending_date` closes a date range on the Claude API's beta Get Project Usage endpoint, `GET /v1/organizations/analytics/projects` (Claude Enterprise plan, `read:analytics` scope). It is a UTC date in YYYY-MM-DD format, is exclusive, and is valid only together with `starting_date`. It may be no later than today and no more than 366 days after `starting_date`. Left out, it becomes today, a value fixed when the first page is served and reused for every later page in that sequence.

```
GET /v1/organizations/analytics/projects?starting_date=2026-03-01&ending_date=2026-04-01
```